An instructor, Daniel, wrote a TypeScript agent that runs tests on practice exercises and gives hints. The worked solutions sit on the same machine in `/opt/course/solutions`, and he doesn't want the agent's shell commands to open them. So far he has moved the folder away before each run.

The TypeScript Agent SDK's sandbox mode covers this with `denyRead`. It belongs to `SandboxFilesystemConfig`, the type of the `filesystem` setting in the `sandbox` option, and lists file path patterns that are denied read access in sandbox mode. The default is `[]`.

```typescript
options: {
  sandbox: {
    enabled: true,
    filesystem: {
      denyRead: ["/opt/course/solutions"]
    }
  }
}
```

`enabled: true` is needed because sandbox mode defaults to off. If Daniel later wants part of that folder readable again, he adds `allowRead` in the same `sandbox` option.